**Troubleshooting: a Python Claude agent runs only the first tool in each response**

*Symptom.* A hand-written agent on the Claude API executes one tool per response, even when the response asks for several.

*Cause.* The code picks out the first `tool_use` block and ignores the others. A `tool_use` block is Claude's request to run a tool, and it holds the tool's name, a unique `id` and the structured `input`. One response can contain parallel calls, and each of them needs its own answer.

*Fix.* Iterate over all content blocks and collect the results in a list. Here `client`, `tools`, `messages` and `run_tool` (your dispatcher) are already defined:

```python
while response.stop_reason == "tool_use":
    tool_results = []
    for block in response.content:
        if block.type == "tool_use":
            result = run_tool(block.name, block.input)
            tool_results.append(
                {"type": "tool_result", "tool_use_id": block.id, "content": json.dumps(result)}
            )

    messages.append({"role": "assistant", "content": response.content})
    messages.append({"role": "user", "content": tool_results})

    response = client.messages.create(
        model="claude-opus-5-6", max_tokens=1024, tools=tools, messages=messages
    )
```

*Verify three things.*

- Each `tool_result` copies `block.id` from the block it answers into `tool_use_id`, and carries the output serialized with `json.dumps(result)`.
- A pass appends exactly two messages before the next request. The assistant message with `response.content` goes first, and a single user message holding every result follows.
- The condition is a `while`, because `stop_reason: "tool_use"` means Claude has determined that a tool call is needed, and that value can return on the next response too. The loop continues for as long as it does.